Rental and lease agreements, vendor and partnership agreements, and consent and waiver forms are among the documents one Claude plugin lists as use cases. The same list includes NDAs and confidentiality agreements, sales proposals and approval workflows, client agreements and service contracts, employment contracts and onboarding documents, and internal approvals, policies, and acknowledgments. These eight groups are the examples in the marketplace listing for Jotform Sign, an e-signature plugin.